A clinic director is setting aside an afternoon for her supervising attorney to prepare Illinois deadline references, and she wants to know what the work covers. In the Claude for Law School Clinics plugin, the Illinois table of `legal-clinic/references/plausibility-bands/IL.md` is a template of eleven `[FILL IN]` rows for the supervisor to complete and confirm. They are the answer to a complaint; the forcible entry and detainer (eviction) response; the notice for nonpayment of rent; the notice for breach of lease; security-deposit return under Chicago's RLTO; the small claims answer; the civil notice of appeal; statutes of limitations for personal injury, written contracts and oral contracts; and an Illinois Human Rights Act lawsuit after an IDHR right-to-sue. Most placeholders include a hint, such as `[FILL IN — 5-day notice]`, while the small claims row is a bare `[FILL IN]`.